The Claude Console's Data retention page, at https://platform.claude.com/data-controls/retention, is where you check that Legacy zero data retention (Legacy ZDR) has been copied to a new internal organization, the staff-use organization for Enterprise Frontier Safeguards (EFS, in beta). Switch the Console to that organization and reload the page. The field to read is **Policy for new workspaces**: it changes from **Anthropic managed** to **Legacy ZDR** when the setting is on. Ask your Anthropic account team if that change doesn't happen.